A freelance event planner talks through a wedding schedule, stops the microphone, and waits for Claude to draw something on her shared board. Nothing appears, and her words are sitting in the chat box.

This is how dictation works in Claude Whiteboards, the shared board feature in beta on Pro, Max, Ultra, Team, and Enterprise plans. Stopping dictation and sending the text are separate actions.

To begin dictating, she selects the microphone next to the send button in the chat box. To stop, she selects the microphone again or presses Escape, and the dictated words stay in the box. They reach Claude when she selects the send button or presses Return. In her case the fix is to press Return, after which Claude can organize the schedule on the board.